# The Message Batch object returned by the Claude API

The Message Batches API processes many Messages API requests at once. A developer creates a batch with `POST /v1/messages/batches`, processing starts immediately, and the batch can take up to 24 hours to complete. A successful call (HTTP 200) returns a Message Batch object, typed `BetaMessageBatch` in the beta API reference, which describes the batch and points to its results once they exist.

The object has ten fields, which fall into three groups.

**Identity.** `type` is always `"message_batch"`. `id` is the unique identifier, for example `msgbatch_013Zva2CMHLNnXjNJJKqJ2EF`. That example begins with `msgbatch_`, but the format and length of IDs may change over time.

**Progress.** `processing_status` is `"in_progress"`, `"canceling"` or `"ended"`. `request_counts` tallies the requests under five keys:

```json
"request_counts": {
  "canceled": 10,
  "errored": 30,
  "expired": 10,
  "processing": 100,
  "succeeded": 50
}
```

Every request begins under `processing` and moves to one of the other four statuses only once processing of the entire batch ends. The five values always add up to the number of requests in the batch. `results_url` is the URL of a `.jsonl` file of results, and it is specified only once processing ends.

**Time.** `created_at`, `expires_at`, `ended_at`, `cancel_initiated_at` and `archived_at` are RFC 3339 datetime strings such as `"2024-08-20T18:37:24.100435Z"`. `expires_at` falls 24 hours after creation. `ended_at`, `cancel_initiated_at` and `archived_at` can be null: `ended_at` is specified only after processing ends, `cancel_initiated_at` only if cancellation was initiated, and `archived_at` records when the batch was archived and its results became unavailable.